A newsroom's developer built a dashboard that labels staff as idle when their Claude spending shows zero. One morning it labels a reporter who has used Claude all week, and the API call behind it returned no error.

The dashboard reads `period_to_date_spend`, a member's spend so far in the current period, from `GET /v1/organizations/spend_limits/effective` in the Spend Limits API for Claude Enterprise organizations. That spend reading can be temporarily unavailable. When it is, the field reads `"0"` and the request does not fail, so an active member can appear to have spent nothing.

Treat `period_to_date_spend` as informational, and don't take `"0"` as proof of inactivity. For reporting on who spent what, the cost endpoint of the Usage and Cost Analytics API reports spend across a date range and can group it by member. It requires the `read:analytics` scope.